Protecting the files of sessions that began after your backup means leaving nothing running while databases are renamed. In a Kubernetes restore of self-hosted Claude Managed Agents, a swap done with components still active can cost those sessions their files before you copy them out. Shut down in two stages ahead of the swap: the dispatcher together with the sandbox pods it manages, followed by the server Deployment.